**Autocomplete offers several classes called `Headers`. Which one goes into Managed Agents webhook verification in Java, and is there any trap with the body?**

Choose `com.anthropic.core.http.Headers` from the Anthropic Java SDK. Its builder takes your request headers, a `Map<String, List<String>>`, through `putAll`. The parameters object itself is `com.anthropic.core.UnwrapWebhookParams`:

```java
import com.anthropic.core.UnwrapWebhookParams;
import com.anthropic.core.http.Headers;

var params = UnwrapWebhookParams.builder()
    .body(rawBody)
    .headers(Headers.builder().putAll(requestHeaders).build())
    .build();

var webhookEvent = client.beta().webhooks().unwrap(params);
```

The trap with the body is re-serialization. `.body(...)` expects the request body as it was received, so never parse the JSON and write it out again before passing it in. The beta `unwrap` call then checks the signature and timestamp and returns the Claude Managed Agents event, or throws `AnthropicWebhookException`.